To get a result from Claude Code as JSON with a known shape, describe the shape as a JSON Schema and pass it to `--json-schema` in a print-mode (`-p`) run, the only mode where the flag is available. Once the agent has finished its workflow, the output is JSON validated against that schema.

```bash
claude -p --json-schema '{"type":"object","properties":{...}}' "query"
```

Replace `{...}` with real properties, since Claude Code exits with an error when the schema is invalid. Do not rely on `format` for client-side checks, because that keyword is treated as an annotation.